**Q: My request to add a credential to a Claude Tag Bundle succeeded, so I assume the secret was verified as working. And I can read it back later if I lose it?**

Neither assumption holds. When Create Bundle Credential in the Claude Tag beta API stores a credential on a Bundle (a set of grants attached to Slack channels or workspaces), the secret is not tried against the service. A successful request therefore doesn't show that the secret works.

No response returns the secret. Both read endpoints leave it out:

```
GET /v1/organizations/claude_tag/bundles/{bundle_id}/credentials
GET /v1/organizations/claude_tag/bundles/{bundle_id}/credentials/{credential_id}
```

The first is List Bundle Credentials, ordered newest first by `created_at`. The second is Get Bundle Credential, which returns one credential.